# Annotated snippet: recording a Claude Tag channel's Slack coordinates in Python

This Python SDK snippet reads a channel from the Claude Tag API (beta, Claude Enterprise organizations only) with the Enterprise Admin API key in `ANTHROPIC_API_KEY`, and builds the key under which an integration should store it.

```python
client = anthropic.Anthropic()

channel = client.beta.organization.claude_tag.slack_channels.retrieve(
    "slch_011CZkZmRt4vNq8sHbYw2KdX"
)

key = (channel.slack.workspace_id, channel.slack.channel_id)  # (1)
under_grid = channel.slack.workspace_id.startswith("E")       # (2)
print(key, under_grid)
```

**(1) The key.** The API's own `slch_` and `slws_` IDs can change, so the record is keyed by the IDs that Slack assigns. With that pair, List Slack Channels filtered by `slack_workspace_id` and `slack_channel_id` finds the channel again.

**(2) The Grid check.** A Slack Enterprise Grid groups several workspaces under one company. A channel shared with an entire Grid can be stored under the Grid's own Slack ID rather than a workspace's. That ID is the Slack org ID, it starts with `E`, and it shows up in `slack.workspace_id`. Calling List Slack Channels with it as `slack_workspace_id` returns the channels stored that way.

**What the flag is for.** Code that explains inherited values often follows a setting's source, the record of where the value comes from, to Get Slack Workspace. For a channel stored under a Grid's ID, that step can fail. The channel inherits any settings that an owner stored on the Grid itself, and the source labels them `slack_workspace`, but Get Slack Workspace returns `404` for that source's ID. When `under_grid` is true, the integration should direct the reader to claude.ai for those settings.